**Finding and attending an MCP group meeting**

Anyone in the Model Context Protocol (MCP) community who wants to attend a Working Group or Interest Group meeting can look at meet.modelcontextprotocol.io, where each meeting has to appear no fewer than 7 days before it takes place. Attendance cannot be limited to one organization, and a group may not hold a closed session, regardless of how or how often it meets. These two obligations were laid down in SEP-2149 (MCP Group Governance and Charter Template), a Specification Enhancement Proposal created 2025-01-15 with Final status.